**The docx skill's decision tree for editing existing documents**

The workflow decision tree in the docx skill of Anthropic's claude-agent-sdk-demos repository sorts edits to existing Word files into three cases. Simple changes to one's own document go through the "Basic OOXML editing" workflow, OOXML being the XML markup inside a .docx file. For someone else's document, the "Redlining workflow", which records edits as tracked changes, is the recommended default. For legal, academic, business or government documents, the "Redlining workflow" is required.